A competitive intelligence analyst has noticed that automated research often stops at the first few references it finds. She wants to know whether newer models look more widely.

Dust, which runs AI agents for enterprise teams, observed a change in autonomous research with Claude. As Claude's agentic capabilities improved, meaning its ability to take steps on its own, the number of sources it consulted for a single research task grew from five to fourteen. Dust co-founder and CTO Stanislas Polu described it this way: "The new Claude models didn't just answer the question; it proactively explored adjacent information and synthesized across sources." He called that behavior exactly what enterprise agents need. The figures are Dust's, reported in Anthropic's case study, which refers to "new Claude models" without naming versions.